Two colleagues at a school district fetch the same month of Claude costs by claude.ai project. The one using the Python SDK gets every project, while the one sending a single cURL request gets a shorter list.

The difference is paging. For a Usage and Cost Analytics API cost report by project and project tag (beta, header `analytics-usage-cost-2026-08-24`, Claude Enterprise only), the SDK and the `ant` CLI request every page automatically. With cURL, each page has to be requested by hand:

1. Send the request and keep the rows from `data`.
2. Read `has_more` in the response. If it is `false`, all rows have arrived.
3. Otherwise, send the same request again with `page` set to the response's `next_page` value, keep those rows, and return to step 2.

Switching the job to the latest SDK or `ant` CLI removes the loop.